A CAD technician has two parts in her queue. One came with a scanned drawing, and the other came only as a 3D model file. She wants to know how each will be handled before pricing.

The claude-for-manufacturing plugin's intake form sorts them with `geometry_path`, a per-line field that decides what the `rfq-to-quote` skill can do at its design step.

The first part is `C2`, the normal case. It applies when the package holds a drawing as a PDF, an image or a text extract of one, and the part is built from that drawing.

The second part is `C1`, which applies when there is a STEP or other 3D file and no drawing. The file is imported and read, and nothing is generated. The intake form contract attaches a warning to this path: STEP import is unverified.